**Q: As an infrastructure engineer, I'd assume SK Telecom cared about serving speed and not only answer accuracy when it rolled out Claude. Did it?**

It did. In Anthropic's case study, Eric Davis, Head of AI Tech Collaboration Group at SK Telecom (SKT), described the work on Amazon Bedrock, where SKT runs Claude: "We dedicated a lot of effort with Bedrock in terms of getting the performance there." He then defined what performance meant to SKT: "Performance wasn't just about model accuracy—the throughput and latency had to meet our standards." The case study calls the Bedrock integration the final breakthrough in SKT's selection of Claude, after brand safety and natural communication abilities.